**Q: I assume AI training at Anthropic wraps up once onboarding is over. Correct?**

No, it continues. After onboarding, Anthropic offers employees a variety of programs it calls "ever-boarding," meaning always-on onboarding. As described in the company's August 20, 2026 post on Claude Academy, these programs deeply explore AI's capabilities and limitations, along with evidence-based practices for working on human-agent teams. Anthropic's stated reason is the pace of the field: with AI moving this fast, it says continuous learning is an expectation for every role.